**Environment variables set in a file versus exported in the shell**

Where an environment variable is defined changes how Claude Code ranks it. A variable exported in the shell stands outside the settings precedence stack, and its priority against a matching settings key is determined per pair. A variable defined within a settings file, such as one a team commits in `.claude/settings.json`, is ranked by the usual levels: managed, command line, project local, shared project, then user. Claude Code applies those levels because the file's `env` block counts as an ordinary key.